The `user_policy` scopes are the granular OAuth scopes for Zoom Phone's user policy endpoints. `phone:read:user_policy` is matched to "Get user policy details" and `phone:update:user_policy` to "Update user policy". The Zoom plugin's `granular-scopes.md` in Anthropic's knowledge-work-plugins repository lists each one only with an `:admin` or `:master` suffix, such as `phone:read:user_policy:admin`, so neither appears unsuffixed.